A Microsoft Foundry deployment is the route to Claude Opus 5.6 on that platform: create one for the model, then send the deployment's name as the model ID. Foundry offers Claude Opus 5.6 hosted only on Anthropic. If the deployment being replaced is hosted on Azure and runs Claude Opus 5.5, 5 or 4.8, or Claude Sonnet 5.6, 5.5 or 5, the switch changes where prompts are processed.